**I don't send any system prompt to Claude, so I figured I'm only paying for my user message when I use structured outputs. Correct?**

Not quite. Turning on structured outputs causes Claude to receive an additional system prompt automatically, one that explains the output format it has to follow. You don't write it, and it appears whether or not you supply a system prompt of your own. It's charged in tokens the way any other system prompt is, which makes your input token count slightly higher than your message alone would suggest.

So a request that classifies a support ticket with a schema in `output_config.format` includes both your ticket text and that format prompt in its input tokens. The increase is small, and Claude's token pricing gives the rates.